A sandboxed computing environment is a requirement of Claude's computer use tool (`computer_toolset_20260801`). It gives Claude a place to interact safely with applications and the web through screenshots, mouse actions and keyboard input. Anthropic's reference implementation shows one way to provide it: the display, desktop, applications, tool code and agent loop all run inside a Docker container for security and isolation. Port mappings on the container let a developer view the environment and interact with it.